`/telegram:access` handles pairing and access policy for the Claude Code Telegram channel, a research preview plugin that pushes Telegram messages into a running session. With Claude Code running under `--channels`, send any message to your bot in Telegram, and it replies with a pairing code. Enter that code in Claude Code:

```
/telegram:access pair <code>
```

Then restrict direct messages to your own account:

```
/telegram:access policy allowlist
```